**A prompt for teaching customers about features**

Some support replies are mainly about teaching: they explain features and best practices, show specific usage examples, link to relevant documentation sections, and suggest related features that might help. The tone for such replies is educational and encouraging. In the Claude Cookbook's "Basic workflows" recipe from December 19, 2024, this job goes to a prompt that casts the model as a product specialist, stored under the key "product" in the Python dictionary `support_routes`. It sits beside the "billing", "technical" and "account" prompts in a ticket routing sample that is not production code.